**Q: I've built plenty of previews with a dedicated block of management quotes. Does the S&P Global earnings-preview-beta template have a section like that too?**

It does not. The template, part of the S&P Global plugin in Anthropic's anthropics/financial-services repository, says plainly: "Do NOT create a separate "Key Management Quotes" section." Its instruction is to weave 3-4 management quotes into the executive thesis on page 1, set as blockquotes at the points where they support the thesis. Each quote is attributed to its speaker and to the earnings call it came from, in this form:

```html
<blockquote>"[Key management quote supporting a thesis point]" — [Speaker], [Q# FY####] Earnings Call</blockquote>
```